**You're approved** with **Set up organizations** is a result that the Enterprise Frontier Safeguards (EFS, in beta) application page can show in Anthropic's Verification Portal after a company applies from a vendor's link. It means the EFS terms aren't open to the company, which clicks **Contact support** for EFS. The data retention exemption is still obtainable where Legacy zero data retention (Legacy ZDR) applies. Under that exemption, Covered Models, the models that require data retention, run under the vendor's Legacy ZDR.